**Billing channel for Claude on Azure? And the AWS and Google equivalents, for comparison.**

On Azure, Claude comes through Microsoft Foundry, which provides Azure-native endpoints and is billed through the Azure Marketplace. On AWS, the offering called Claude Platform on AWS is billed through AWS Marketplace, with Anthropic as its operator. On Google's side, Claude Models on Google Cloud is billed through Google Cloud.

All three let you keep the cloud account and billing you already have. Take care with the AWS names, because Claude Platform on AWS is a different offering from Amazon Bedrock, which AWS itself operates inside the AWS security boundary.